After a successful test, a junior engineer at a nonprofit food bank reaches the end of the setup checklist for the donor-pantry MCP server and assumes the last step is to tear everything down, as one might after a tutorial.

That would undo a working deployment. An MCP tunnel in Claude Enterprise is what the pantry server's custom connector points at: the connector URL joins the route name, the tunnel domain and the server's path, as in `https://docs.abc123.tunnel.anthropic.com/mcp`. Volunteers' coordinators will keep using Claude with that connector, so the tunnel stays.

Removing the tunnel is a cleanup step reserved for one condition: the organization no longer needs the tunnel. If the food bank later retires the pantry server and has nothing else to route through it, that is the time to remove it. Passing verification on a Docker Compose install is not a reason to do so.